The weekly-brief command in the Common Room plugin, a partner-built plugin in Anthropic's knowledge-work-plugins repository, includes a fallback for when Claude cannot read a calendar. If no `~~calendar` connector is available, the command tells Claude to ask the user to list their external calls. For each call, the user is asked for three details: the company name, the date and the attendees.